The personal-data file shared by the skills of Anthropic's small-business plugin, `small-business/shared/personal-data.md`, includes identity documents on its list of fields never reproduced in any output. Government ID and passport images are covered, and so are government ID and passport numbers. The file adds "anything from an I-9" to the same entry, so no part of that form is reproduced.